`production-ready-agent/seed/memories/keswick.md` is a seed memory entry in Anthropic's cwc-workshops GitHub repository. It belongs to Deal Desk, a workshop sample app built on the Claude Managed Agents API that puts a chat-first UI over a multi-agent M&A (mergers and acquisitions) research team. The file, headed "Keswick Drives - PASSED (2025)", describes a maker of variable-frequency drives with $28M in revenue. It is one of the prior-deal lessons that Deal Desk's coordinator agent reads from a memory store. Keswick Drives is a fictitious company, and its financials are made up, as are all the companies and figures in the workshop.